**I have an idea for an app and can describe it in ordinary words, and I'd like it to run on Form.io. If I just tell Claude to build it with the Form.io plugin, which part picks that up?**

That request matches formio-application, which the Form.io plugin's marketplace listing calls the default "build me an app" orchestrator. Starting from an idea written in plain language, the skill builds a new application backed by a Form.io project. It has a second use as well: when an app already exists, formio-application can extend it with a new feature. The skill belongs to the library that the plugin bundles with the Form.io MCP server.